**The Credential kind field**

**Credential kind** is a field on the **Connection** page of the Enterprise Admin Console, where administrators manage Claude Desktop 3P. It sets how users authenticate to the inference provider, the service that receives the app's model requests. This authentication is separate from the user's Claude sign-in. Choose an interactive sign-in wherever the provider offers one, because that leaves no shared credential to distribute or rotate.